**Q: I've just joined a research desk, and a colleague said the `morning-note` command in the equity-research plugin of Anthropic's anthropics/financial-services repository includes trade ideas. So I can treat those as recommendations and circulate the note as is, right?**

No. Your colleague is right about the trade ideas: the command tells Claude to load the `morning-note` skill and draft a concise morning note covering overnight developments, earnings reactions and trade ideas across the coverage universe. The result is still a draft. The repository's README says that its agents draft analyst work product for review by a qualified professional, that they do not make investment recommendations, and that "every output is staged for human sign-off." It also makes you responsible for verifying outputs and for compliance with the laws and regulations that apply to your firm.